**Q: I just came across a skill called buyer-list in Anthropic's financial-services repo. What is it for?**

A: The buyer-list skill is part of the Investment Banking plugin in Anthropic's GitHub repository anthropics/financial-services. It builds and organizes a universe of potential acquirers for sell-side M&A processes, meaning deals worked on behalf of the company being sold. The skill does three things with that universe: it identifies strategic and financial buyers, assesses how well each one fits, and prioritizes outreach. Its description gives three situations for using it: preparing for a sell-side mandate, building a buyer universe, or evaluating potential partners.